# How to move an Owner to a custom role with Owner access (beta)

In Claude Enterprise, Owners get their permissions from the Owner role directly and skip custom roles, the permission sets assigned to groups. Owner access, a beta permission, removes the choice between making someone an Owner and managing them with custom roles. It gives a custom role all the admin permissions of an Owner, while the custom roles assigned to the user's groups still govern capabilities, connectors, and models. It matches the Owner role and does not match the Primary Owner role.

**Who can do this:** Owners, Primary Owners, and custom roles with Identity & Access set to "Can manage" can turn on Owner access.

## Turn on the permission

1. Go to Organization settings > Roles.
2. Open the role you want to edit, or click "Add role."
3. On the Permissions tab, turn on Owner access.
4. Click "Save role."

## Move the person, in this order

1. Add the Owner to a group that is assigned to the role.
2. Change their role to "Custom."

The order matters. Owner access applies only to users whose role is "Custom" and who belong to a group assigned to the role, and switching an Owner to "Custom" removes their built-in Owner access. Adding them to the group first means the custom role is in place when the built-in access goes away.

If roles come from directory sync with group mappings, map the user's identity provider group to "Custom" rather than Owner.

## Check the result

Open the "⋮" menu on the member's row in Organization settings > Members and select "View effective role." The option was absent while the person was an Owner, because built-in roles (User, Admin, Owner, Primary Owner) leave nothing to compute. It appears only once the role is "Custom" and at least one custom role is assigned through a group.